# How to Prepare Formation and Registration Paperwork with the Legistry Connector

Legistry's connector in the Claude marketplace supports founding work for a German GmbH or UG. The tasks below are grouped by topic and do not describe a legal sequence.

**1. Meet the prerequisite.** Using the connector requires a Legistry account with at least one company in it.

**2. Do the research.** Ask Claude to search the Handelsregister (commercial register), tax offices, notaries, banks, countries or domains. The tool list includes `check_domain_availability`.

**3. Prepare the formation items.** The listing names three things that Claude can prepare, and each has a matching tool:

- notary matters, with `create_notar_vorgang`
- opening balance sheets, with `create_eroeffnungsbilanz`
- entries in the Transparenzregister (transparency register), with `create_transparenzregistereintrag`

**4. Handle the trade filing.** Claude can fill out a Gewerbeanmeldung (trade registration) and send it for signature. The relevant tools are `create_gewerbeanmeldung` and `create_gewerbeanmeldung_unterzeichnung_link`. Re-registrations (Gewerbeummeldung) and deregistrations (Gewerbeabmeldung) can be filled out and sent for signature as well, and the list contains `create_gewerbeummeldung` and `create_gewerbeabmeldung`.

**5. Turn to taxes.** Have Claude fill out the Fragebogen zur steuerlichen Erfassung, the tax registration questionnaire; the tools include `create_steuerliche_erfassung`. Under the same heading of taxes, the listing says that Claude can view ELSTER processes and prepare messages to the Finanzamt, the tax office.

The listing's verbs mark what each task covers. Formation items and messages to the tax office are prepared, the questionnaire is filled out, ELSTER processes are viewed, and trade filings are filled out and sent for signature.